**Lecture notes: IDs that depend on their Bundle in the Claude Tag API**

The Claude Tag API (beta, Claude Enterprise organizations only) issues IDs whose prefix tells you the kind of resource. Four kinds fill placeholders in request paths:

| Placeholder | Resource | Prefix |
| --- | --- | --- |
| `{bundle_id}` | Claude Tag Bundle | `capp_` |
| `{target_id}` | Bundle target | `btgt_` |
| `{credential_id}` | Bundle credential | `apc_` |
| `{domain_id}` | Domain entry | `apr_` |

**Point 1: malformed and unknown are different failures.** An `id` that isn't a valid identifier of its kind earns a `400`. A valid one that can't be found earns a `404`. For a channel or workspace `id`, the `404` means that it names none of your organization's channels or workspaces.

**Point 2: a Bundle `404` has two causes.** Either no such Bundle exists, or it belongs to a different organization. A well-formed request gets this response even if something else in it is also wrong, so a second error can surface after you correct the Bundle ID.

**Point 3: credentials and domain entries are looked up through the Bundle in the path.** A valid `apc_` or `apr_` ID returns `404` when that Bundle doesn't hold it. Pairing a credential from one Bundle with the `capp_` ID of another produces exactly this result.

**Point 4: a target can stop resolving.** Attaching a Bundle yields a Bundle target, which names a Slack channel or workspace. A valid `btgt_` ID returns `404` in three situations: the target belongs to another Bundle, it was detached, or its channel or workspace is no longer set up in Claude Tag.

**Practical consequence.** When you save a target, credential or domain entry ID, save its Bundle ID beside it.